**Getting past a 512 MiB event read limit on Docker Compose**

A self-hosted Claude Managed Agents server on Docker Compose reads at most 512 MiB of a thread's events into memory by default, because its container starts without a memory limit. A larger read limit comes from setting a memory limit of at least 6 GiB in `docker-compose.yml`. After sessions go idle and sandboxes stop, apply the edit with:

```bash
docker compose up -d --force-recreate cma-server
```

Then confirm that `docker compose ps cma-server` reports `healthy`. The service that needs the memory limit is `cma-server`.